**Measured quality gains justify higher effort**

An application that generates long documents with Claude Fable 5.1 should step up to `xhigh` or `max` effort only where testing has shown better output. Without that evidence, the higher levels may just bring longer thinking, since the model can draft a long deliverable before writing it out again. The simplest setup for these requests is the recommended starting level, `high`.